**Finding one day's usage for each connector in the Claude API**

To see how much each connector was used on a particular day, an organization can query the analytics part of the Claude API. The figures are reported per connector, and a cursor is the means of paging through them. The operation that supplies this data is named Get Connector Usage, and it is a GET request:

```
GET /v1/organizations/analytics/connectors
```